**`TaskUpdate`, `/copy` and `/commit-push-pr` in Claude Code 2.1.20**

`TaskUpdate`, a Claude Code tool, gained the ability to delete tasks in version 2.1.20, released January 27, 2026. The `/copy` command was made available to all users in that release. The `/commit-push-pr` skill also changed: it began to post pull request (PR) URLs to Slack channels automatically, when configured via MCP tools.